**I set `ANTHROPIC_IDENTITY_TOKEN_FILE` to `/tmp/gha-jwt` and expected GitHub Actions to fill it in. What puts the token there for `ant apply`?**

A step that you add to the workflow does. Give the job the `id-token: write` permission, which lets it request an OIDC identity token, and place this step ahead of the one that runs `ant apply --yes .`:

```yaml
- name: Fetch GitHub OIDC token
  run: |
    curl -fsS -H "Authorization: Bearer $ACTIONS_ID_TOKEN_REQUEST_TOKEN" \
      "$ACTIONS_ID_TOKEN_REQUEST_URL&audience=https://api.anthropic.com" \
      | jq -r .value > "$ANTHROPIC_IDENTITY_TOKEN_FILE"
```

The request sends `$ACTIONS_ID_TOKEN_REQUEST_TOKEN` as a bearer token and appends the audience `https://api.anthropic.com` to the URL. `jq -r .value` pulls the token out of the response, and the redirect saves it at the path that the variable names. `ant apply`, which syncs Claude API resources from your repository's files, then authenticates through Workload Identity Federation instead of a stored API key.